Asking an agent a question with a Slack `@mention` and reading the answer in-thread is the use case behind one of Anthropic's Managed Agents quickstarts. The agent is a Claude Managed Agent, meaning that Anthropic runs it with a server-side session and sandboxed tools. The project is titled "Slack × Claude Managed Agents", and its code sits at `managed-agents/slack` in the GitHub repository anthropics/claude-quickstarts.